**Checking a TypeScript version before adding Claude API calls**

A team whose server-side project still compiles with TypeScript 4 is outside the supported range of Anthropic's client library for the Claude API, while a project on version 5.0 or anything newer is inside it. The lower bound is inclusive: TypeScript >= 5.0. That is the stated TypeScript support of the Anthropic SDK for TypeScript, the `@anthropic-ai/sdk` package.